Where is the switch? A developer at a translation agency wants her subtitle-editing agent to receive model answers in one piece, and she can't find an option for it under the provider that the server uses today.

Self-hosted Claude Managed Agents turns streaming off only through the `gateway` provider. Its setting is `inference.gateway.streaming`, and replies stream with every other provider. Her server therefore has to switch to `gateway`.

Before switching, she removes any settings that `gateway` doesn't accept. `inference.model_fallback` is one example. If such a setting remains, the server won't start.

The switch is the middle step of three. Ahead of it, she raises the read timeouts of the model gateway (the service that relays model calls) and its proxies to match `limits.model_call_timeout`, 20 minutes by default. After it, she sets `inference.gateway.streaming` to `false` and applies the change.